A computer science student contributing to open source for a course has been taught to split code into many small functions. In his patch to the Anthropic SDK for Python, one new private function is called from exactly one place, while a few lines of logic elsewhere have been pasted into two methods. He isn't sure which of these the project wants as a separate function.

The style notes in the CLAUDE.md file of the anthropics/anthropic-sdk-python repository settle it by counting uses. A helper that has only one caller is inlined, meaning its body moves into the place that calls it. When the same logic appears twice, the code keeps one helper for it.

He has the two cases the wrong way round. The single-use function should be folded into its caller, and the pasted lines should become one helper that both methods call.